**Q: I'd like a script to check my Claude Code plugin and act on the result. Do I have to scrape the text that `claude plugin validate` prints?**

No scraping is needed. Claude Code 2.1.259 (September 2, 2026) added a `--json` flag to `claude plugin validate`, which produces a machine-readable validation report:

```
claude plugin validate --json
```

Have your script parse that JSON report in place of the text output. The flag arrived in 2.1.259, so make sure the machine that runs the script has that version or a later one. Running `claude --version` there tells you which version is installed.